**Which activity marks the start of a domain capture claim?**

An organization reviewing when a domain capture claim began over personal accounts on verified domains can look in the Claude Compliance API activity feed (`GET /v1/compliance/activities`). The record provides an `actor`, plus optional `id`, `created_at`, `organization_id` and `organization_uuid` values and its `type`. Code that parses it should not expect a `domain_claim_id`, because the schema for this event does not list one. The type value of this record is `domain_claim_initiated`.